`default_config` and `configs` are two fields of the `agent_toolset_20260401` entry in a Claude Managed Agents (beta) agent's `tools`. `default_config` sets the toolset's default configuration, while `configs` addresses individual tools by `name`. The TypeScript entry below enables the toolset with the `auto` permission policy and turns off both web tools. Under `auto`, a call can pause for your approval. Answer `deny` when nobody is watching the run, and never answer `allow` to every paused call.

```typescript
{
  type: "agent_toolset_20260401",
  default_config: { enabled: true, permission_policy: { type: "auto" } },
  configs: [
    { name: "web_fetch", enabled: false },
    { name: "web_search", enabled: false },
  ],
}
```